Running a one-afternoon poetry workshop, an instructor wants a small Python script that suggests rhymes on a borrowed classroom computer. Setting up full AWS request signing there is more trouble than the script deserves, and her stopgap idea is to paste in her permanent AWS keys.

Claude Platform on AWS, Anthropic's API operated through AWS infrastructure, supports short-term API keys for cases where SigV4 signing isn't practical, such as browsers and simple scripts. She mints one with the token-generator package for her language and passes it to the client as `api_key`:

```python
from anthropic import AnthropicAWS

client = AnthropicAWS(api_key="<short-term-key>")
```

`AWS_REGION` and `ANTHROPIC_AWS_WORKSPACE_ID` still need to be set, since neither has a default. The key lasts 12 hours at most, and less if she requests a shorter duration or the underlying AWS credential expires sooner.